Every time a customer opens a ticket in a help desk product, the C# request handler builds a brand-new assistant with the same name, model, system prompt and tools. After a week the team has a long list of identical definitions and can't say which one handled which ticket.

In Claude Managed Agents (beta), an agent is a persistent object. It keeps existing after the call that created it, so the intended pattern is to create it once and refer to it by ID from then on. The help desk should take agent creation out of the ticket handler, keep the ID, and pass that ID whenever it starts a session. With the Anthropic C# SDK:

```csharp
using Anthropic.Models.Beta.Sessions;

// storedAgentId and storedEnvironmentId were saved earlier
var session = await client.Beta.Sessions.Create(new()
{
    Agent = storedAgentId,
    EnvironmentID = storedEnvironmentId,
});
```

All tickets now run against one agent definition.